For a Claude Platform organization, daily Claude Code metrics can be requested with a date and two headers. In the cURL command below, `starting_at=2025-09-08` supplies the date, `x-api-key` carries a Console Admin API key from the `ANTHROPIC_ADMIN_KEY` variable, and `anthropic-version` is `2026-10-21`.

```bash
curl "https://api.anthropic.com/v1/organizations/usage_report/claude_code?starting_at=2025-09-08" \
  -H "anthropic-version: 2026-10-21" \
  -H "x-api-key: $ANTHROPIC_ADMIN_KEY"
```

The path ending in `usage_report/claude_code` is the Claude Code Analytics API endpoint.